**A colleague added the Claude Enterprise MCP tunnel relay hosts to our proxy's company-wide TLS bypass list. Good enough?**

The hostnames may be right, but the scope is too wide. Exempting the tunnel client from a forward proxy's TLS interception means exempting `elm.relay.anthropic.com` and `maple.relay.anthropic.com`, the two hosts that it connects to. That exemption belongs only on the tunnel stack's egress addresses. Restricting it this way keeps inspection and Tenant Restrictions in force for your other machines. Replace the company-wide entry with a rule that matches both hostnames and is limited to traffic from the stack's egress addresses. If you use Tenant Restrictions, `api.anthropic.com` stays under interception.